Checking competitor prices for 300 garden products, a retailer's developer plans to have Claude loop over them in one script and assumes that a single script means a single hit against rate limits.

That assumption is wrong. The approach is programmatic tool calling, in which Claude calls your tools from code in a code execution container, and those calls share the rate limits of regular tool calls. Each one counts individually, so this loop over 300 products counts 300 times:

```python
for sku in skus:
    price = await get_competitor_price({"sku": sku})
    print(sku, price)
```

For cost, programmatic tool calling uses the same pricing as code execution, and the tool results passed to the script do not count toward input/output token usage. The feature requires code execution tool version `code_execution_20260120` or later on the Claude API and a supporting model such as `claude-fable-5-1`.